**Build says "top-level statements must precede type declarations". What did I put in the wrong place?**

*My `Program.cs` for a small Claude tool starts like this:*

```csharp
using Anthropic;

record Ticket(string Title);

var client = new AnthropicClient();
```

That message is compile error CS8803, and the `record` causes it. In a C# file that uses top-level statements, a `record`, `class` or `struct` cannot sit above code such as the line that creates the Anthropic SDK client. Move every type definition below the last top-level statement, to the end of the file:

```csharp
using System;
using Anthropic;

var client = new AnthropicClient();
var ticket = new Ticket("Login fails");
Console.WriteLine(ticket);

record Ticket(string Title);
```

The statements can still use `Ticket` even though its definition comes later.